Scripts in the Claude API's code execution sandbox can't be granted access to the member tools for computer use or browser use, such as `screenshot`. Only the model may call those members directly, since the one caller list accepted on their entry is `["direct"]`. The same entries can't use strict tool use through `strict` and can't carry sample calls through `input_examples`. Each attempt is rejected with an `invalid_request_error`. The entries with these limits are the Messages API client toolsets `browser_toolset_20260801` and `computer_toolset_20260801`.